**Q: Filling out an `anthropic_federation_rule` in Terraform. Should I set `audience`? And would `applies_to_all_workspaces` save me some trouble later?**

Usually no on both counts. For a Workload Identity Federation rule on the Claude API, `audience` belongs only when your workloads mint identity tokens with a custom audience. Otherwise omit it. For the workspace, favor `workspace_id`, as in `workspace_id = anthropic_workspace.research.id`, which ties the rule to one workspace. Reserve `applies_to_all_workspaces` for a rule that really must cover every workspace in the organization. When a rule covers all workspaces or more than one, the workload's federation profile file names the workspace to use through its own `workspace_id` setting.